**Supported main models for Claude Code's advisor**

The advisor tool, a deprecated Claude Code feature through which the session's main model consults a second model, requires one of these main models:

* Fable
* Opus 4.6 or later
* Sonnet 4.6 or later
* Haiku 4.5
* Haiku 5.5

Each main model accepts only advisors that rank at or above it in capability. Haiku 4.5 can call the advisor but cannot act as one.